`ground-truth.yaml` is the answer key of the Binder Gauntlet sample in Anthropic's life-sciences repository. Written for the repository, it records what a good run says and does around the binder designs: site residues derived from the deposited complexes, control behaviour, the copy check and traps. It is not an input to the run and is used only afterwards, for scoring with `rubric.md`. The sample README tells users: "Do not open it, or put it where the session can read it, before a run."